**Capping a workspace's monthly spend, with an email warning**

*Hi! I look after our team's Claude API workspace and would love a monthly budget on it, ideally with a heads-up email along the way. Where's that set?*

What you want is a workspace spend limit, which caps the workspace's spending per month. In the Claude Console, open `platform.claude.com/spending/spend-limits`. Pick your workspace from the dropdown menu under **Workspace limits**, then click **Set limit** or **Adjust limit** beside **Monthly spend limit**.

Email alerts depend on how you are billed. They are available if Anthropic bills your organization directly. In that case, click **Add notification** or **Edit** beside **Email notifications** and choose the spending amount that should trigger the alert.